**I'm setting up my first `EnvironmentWorker` for a Managed Agents self-hosted sandbox. I gave the key to the client, so I'm done with auth, right?**

Not quite: the environment key goes in two places. `ANTHROPIC_ENVIRONMENT_KEY` is the `sk-ant-oat01-...` credential for one Claude Managed Agents environment's work queue. Pass it to the client as `auth_token=` in Python or `authToken` in TypeScript. Pass it again to `EnvironmentWorker`, the SDK helper that polls for work and executes tools, as `environment_key=` in Python or `environmentKey` in TypeScript.

The client half in Python:

```python
import os
from anthropic import AsyncAnthropic

environment_key = os.environ["ANTHROPIC_ENVIRONMENT_KEY"]
client = AsyncAnthropic(auth_token=environment_key)
```

When you construct `EnvironmentWorker` (from `anthropic.lib.environments`), include `environment_key=environment_key` among its arguments.